**A tidy-up pull request deletes a header**

While trimming boilerplate from a seed supplier's API client, an intern removes the version header. The one call he tried raised no complaint about it. His fallback idea is to keep the header and leave it blank.

Neither change is safe with the Claude Compliance API. Omitting `anthropic-version` triggers this message on only some endpoints, such as the Security posture endpoint, so a single test can miss it:

```text
anthropic-version: header is required
```

An empty or unavailable value is refused by every endpoint, with a message that repeats what was sent:

```text
anthropic-version: "2026-10" is not a valid version
```

Both responses are 400 `invalid_request_error`. The client should set `anthropic-version` on every request, using one of the versions in the published API versions list.